Zapier for Real Estate is a Claude marketplace plugin whose listing describes several kinds of contact and lead work. According to that listing, it can find and update contacts, add notes and tasks, text new leads within minutes, and rank who to call first. These abilities appear as part of working real estate leads and deals in Follow Up Boss, kvCORE and Lofty.